**The same triage work for about a sixth of the price**

Six runs of one job split into two price groups: three averaged $3.36 USD a session and three averaged $0.57 USD. All six used Claude Sonnet 5 on Anthropic's 20-issue triage task on August 19, 2026, capped output with `max_tokens` at 700, and left the thinking option unset. The 83% gap between the groups tracked the setting that Anthropic toggled, which was prompt caching on the Claude API: off for the dearer sessions, on for the cheaper ones.